**Q: Is `--session-id` asking for my agent's ID, or maybe the title I gave the session?**

Neither one. In the `ant` CLI, `--session-id` takes the `id` of the Claude Managed Agents session, which `ant beta:sessions create` returns in its JSON output:

```json
{
  "id": "session_01JZCh78XvmxJjiXVy3oSi7K",
  "status": "running"
  /* ... */
}
```

Copy that `id` and reuse it for the three event commands: `ant beta:sessions:events send` to post an event, `ant beta:sessions:events list` to read events, and `ant beta:sessions:events stream` to watch them arrive. For example:

```bash
ant beta:sessions:events stream \
  --session-id session_01JZCh78XvmxJjiXVy3oSi7K --format jsonl
```

The agent ID belongs one step earlier, in the `--agent` flag of the create command.